**Arguments of `anthropic_federation_rule`**

`anthropic_federation_rule`, the resource in the public beta Anthropic Terraform provider that binds an external OIDC identity to Anthropic, has five required arguments: `issuer_id`, `match`, `name`, `oauth_scope` and `target`. It also accepts five optional ones: `applies_to_all_workspaces`, `deletion_protection`, `description` (free text), `token_lifetime_seconds` and `workspace_id`. Although listed as optional, `workspace_id` is required unless `applies_to_all_workspaces` is `true`.

```terraform
resource "anthropic_federation_rule" "example_federation_rule" {
  issuer_id = "fdis_01SDCCSbTxrXDpWc1phhtcfK"
  match = {
    claims = {
      event_name          = "push"
      ref                 = "refs/heads/main"
      repository_id       = "123456789"
      repository_owner_id = "987654321"
    }
  }
  name        = "prod-deploy-pipeline"
  oauth_scope = "workspace:developer"
  target = {
    service_account = { service_account_id = "svac_01SDCCSbTxrXDpWc1phhtcfK" }
  }
  workspace_id = "wrkspc_01AbCdEfGhJkLmNpQrStUvWx"
}
```